**While we're moving sign-in to HTTPS for the self-hosted Claude Managed Agents upgrade, can I also rename the issuer entry to something nicer?**

Leave it alone. The server records who owns a resource by the issuer entry's `name` together with the caller's subject, which is the ID that `subject_claim` selects. If the provider, the entry `name` or the subjects change, callers can lose access to their own resources or take over someone else's.

For the same reason, the HTTPS move (needed when you upgrade from 0.17.0 or earlier with an `http://` `issuer_url`) begins with a check: every caller must have the same subject at the HTTPS address. If any caller doesn't, stop and follow the documentation in the new release's archive.